A community garden volunteer gets the same question every spring about how to start seeds indoors. He would like to answer it once on Instagram, in a few slides that people can follow, drawing on the growing guides he already trusts.

For teaching posts like this, the plugin Instagram Posts Skills - Automations.app offers the skill `instagram-educational-post`. The plugin is listed in the Claude marketplace on claude.com, and its listing describes the skill as designing a practical Instagram tutorial, explainer, checklist or tip carousel, meaning a multi-slide post, using credible source material and clear examples. The volunteer's topic could take any of the four forms: a tutorial walking through sowing, an explainer on why seedlings fail, a checklist of supplies, or a set of tips. His growing guides correspond to the credible source material, and a single tray of tomatoes could be the clear example.